A Claude Tag Bundle can hold read-only credentials, secrets for outside services that a person changes in claude.ai because the API can neither update nor delete them. A new credential conflicts with one of these if its `allowed_hosts` list covers a host that the read-only one covers too. The beta Create Bundle Credential endpoint rejects that request with a 409 status and the `error.details.error_code` value `credential_host_in_use`.